Before trusting a list of Microsoft Purview sensitivity labels from Anthropic's Compliance API (beta, Claude Enterprise), check whether Anthropic read the file's labels at all. The outcomes are that labels were looked for and listed (`found`), a label couldn't be read (`unreadable`), the kind of file isn't one Anthropic reads labels from (`not_applicable`), or the read didn't happen or didn't finish (`not_checked`). A branch statement needs a default case, and an unrecognized value belongs with `not_checked`. These outcomes are carried in the `type` field of `purview_sensitivity_labels`.